**Pre-launch checklist: thinking progress updates on Claude Platform (beta)**

Progress updates are `thinking` blocks whose text can be shown to a waiting user. Work through these items before shipping an agent that pairs them with turn-scoped system messages, which are instructions that last until the next user message.

1. **Beta header.** Progress updates are in beta and are switched on with `thinking-display-updates-2026-08-18`.
2. **Data retention.** The feature is eligible for zero data retention (ZDR). Restrictions apply to Covered Models.
3. **Platform.** The beta is offered on the Claude API, Amazon Bedrock, Amazon Bedrock (bedrock-runtime), Claude Platform on AWS, Claude Models on Google Cloud in both the Anthropic managed and Google managed forms, and Microsoft Foundry. With bedrock-runtime, the beta name goes in the request body's `anthropic_beta` array.
4. **Request shape.** In the Python SDK, use the beta namespace, list both betas, and set `display` to `"updates"` on adaptive thinking. Here `tools` holds the agent's tool definitions and `messages` holds the conversation so far:

```python
client = anthropic.Anthropic()

response = client.beta.messages.create(
    model="claude-opus-5-6",
    max_tokens=16000,
    betas=[
        "thinking-display-updates-2026-08-18",
        "mid-conversation-system-clear-at-2026-08-21",
    ],
    tools=tools,
    messages=messages,
    thinking={"type": "adaptive", "display": "updates"},
)
```

5. **Fallback.** Check whether turn-scoped system messages are available where the agent runs. If they aren't, a mid-turn reminder can't be sent this way, and the system prompt should ask Claude for regular updates.